An internal gateway at a logistics startup expects a header called `team_key`, and the developer also considers passing a caller tag as `X-Anthropic-Caller`. Both are meant for requests reaching the company's prompt-screening server.

Neither name is valid as a custom request header in Inference hooks, the Claude Enterprise feature that asks an AI security server for allow or deny verdicts. Names must consist of standard HTTP token characters and use `-` in place of `_`, so the first should become `team-key`. The second falls under a reserved prefix. These names are off limits:

- request-framing headers such as `Content-*` and `Host`
- proxy and cookie headers
- client-address headers such as `X-Forwarded-*`
- the `webhook-*` signature headers
- anything matching `X-Anthropic-*`

Header values have one rule of their own: they must be printable ASCII.